The router of the support-desk example app in anthropics/single-agent-loop-kit received the verdict `main` in the single loop plan of the as-tool run, audited 2026-10-09. That verdict marks the agent that becomes the single loop. The plan's one-sentence reason reads: "It routes every request and already writes the final reply, so it is what becomes the single loop." It cites `app/orchestrator.py:65-92` and `router.md:25` as evidence and rates its confidence as high.